The `server-card/check` report of the MCP Inspector CLI sorts its Server Card hosting checks into five groups. Document covers reachability, validity against the v1 schema, the media type `application/mcp-server-card+json` and HTTPS. CORS preflight and CORS on GET follow. Caching covers `Cache-Control`, `ETag` and a 304 on revalidation. Consistency is always skipped in the CLI because nothing is connected, and the web client's browser probe has no CLI equivalent.

```bash
mcp-inspector --cli --method server-card/check https://example.com/mcp/server-card
```